A game programmer wants to hand a long refactor to an AI coding tool and get on with level design. He is tired of approving every step, yet he does not want something deleted that he cannot get back.

Claude Code's auto mode was built for this tension. Anthropic designed it to balance users' desire not to be interrupted with a system that helps avoid harmful actions. Instead of showing a permission prompt, auto mode routes each tool call through a classifier, an automated check that decides whether the action may proceed. The classifier targets three kinds of action: those that are irreversible, those that are destructive, and those aimed outside the user's environment. The programmer's routine steps are therefore screened by the classifier and do not wait on his approval one at a time.